**Q: Our auth server issues a brand-new session whenever someone logs in. Will that clash with sign-up from our Claude connector?**

It will, unless you handle the handover. In sign-up from a connector, part of the signing in with Claude beta, a person clicks **Continue with Claude** in Claude's dialog box and later returns to your server to complete the connection. Claude's request has to survive until then. A server that resets the session at login must carry the request over to the new session, or the request is gone when the person comes back.

The same symptom has a second cause: a `SameSite=Strict` session cookie. If yours is set that way, change it to `SameSite=Lax`.